When a user expects meeting numbers, passwords, webinar behavior, Meeting SDK auth or ZAK/OBF rules (requirements that come up for meetings outside the app's account), the project is about a real Zoom meeting. The partner-built Zoom plugin in anthropics/knowledge-work-plugins treats those expectations, and any requirement that is specifically a Zoom meeting, as reasons to rule out one product. Its "Custom Meeting UI (Web)" guide says the Zoom Video SDK should not be used there.